Before changing a parameter midway through a Claude API message thread (beta), ask two things: is it sent once or every time, and may its value move? A parameter sent only on the opening request, like `system`, is create-only. One that repeats unchanged on all requests, like `output_config`, is fixed. One that can take a new value whenever you like is free. That last group covers `metadata`, `service_tier`, `stream`, `stop_sequences` and `max_tokens`, plus any other field that message threads set no rule for.